# Worked example: one email, three drawings

Suppose an estimator receives an email that asks "can you do this?" and attaches three PDF drawings for three different parts. The email body states quantities and delivery dates. This example applies the instructions in customer-inquiry-intake, the skill in Anthropic's Claude for Manufacturing plugin that extracts requests for quotation (RFQs).

**Reading the email.** The skill notes that in this format the commercial terms are often in the email and the technical content is in the attachments. The email body is therefore extracted as an input. It is not skipped as a covering note.

**Counting the inquiries.** Three attachments produce one inquiry with three line items. The skill says a multi-attachment RFQ is never several inquiries, because splitting the package loses the fact that the customer wants the parts together, which is often the whole commercial point.

**Recording differences between lines.** Suppose the first part is due earlier than the other two, the second has a larger quantity, and the third carries a different certification. The skill treats this as normal. Parts in one package can differ in delivery date, quantity and certification, and the skill's contract holds dates per line for exactly this reason.

**Handling a tolerance that is not stated.** Suppose no tolerance is given for one dimension of the third part. Claude is told never to infer a tolerance from a drawing, or from a photograph of one, so it does not supply a value. The skill does not permit a `specs` entry that has no source reference.